A crossword-construction site shows its new Claude login and billing controls as plain underlined text beside a small logo. The developer copied the markup faithfully and wonders whether the element should have been a `<button>`.

The element is right. Both Claude Platform OAuth button samples, `sign-in-with-claude.html` for sign-in and `link-your-claude-organization.html` for Linked billing, use a link element with the `claude-button` class:

```html
<a class="claude-button" href="/auth/claude">
<a class="claude-button" href="/claude/billing/link">
```

The missing piece is the Claude button CSS, which both samples need in addition to their HTML. Its `<style>` block goes in the page's `<head>`. If the site's Content Security Policy doesn't allow inline styles, the rules go in its style sheet instead. The buttons are part of a beta that might not be suitable for production use, and endpoints, parameters and behavior can change.